Deciding which Etsy tags to keep, which to swap and which to drop calls for setting them side by side on estimated searches and competing listings. A seller who pastes in a set of tags or keywords, or who wants to know which phrase is the better one, is asking for that comparison. In the Claude marketplace plugin Keyword Research for Etsy, the listing assigns this job to the compare-keywords skill.